An engineering lead at a logistics company has let his developers use AI only to suggest short snippets of code. A teammate argues that it could take on far more of the job, and he asks which parts other teams have actually handed over.

Anthropic's 2026 Agentic Coding Trends Report answers this in its foreword. It says that in 2025, engineering teams discovered that AI could handle entire implementation workflows, meaning the connected steps of building a feature rather than one isolated edit. The report names four activities: writing tests, debugging failures, generating documentation, and navigating increasingly complex codebases.

He can check his team's habits against those four. The same foreword adds that using AI effectively still requires active supervision, validation, and human judgment, especially for high-stakes work.